By mid-quarter, Mei's event spreadsheet has so many rows that the important ones are hard to spot. She also deletes each row once its date passes, and later can't recall how similar events turned out.

The catalyst-calendar skill in the equity-research plugin of Anthropic's anthropics/financial-services repository has a note for each issue. It color-codes catalysts, the upcoming events that could move a stock, by impact level: red for high impact, yellow for moderate and green for routine. With that scheme Mei can look at the red rows first. The skill also says to archive past catalysts together with their actual outcome, and gives the reason: doing so builds pattern recognition over time. Instead of deleting a finished row, Mei would keep it and record what really happened.